**I keep `fallbacks` set when resuming a paused turn. If Claude refuses that resume request, will the fallback model step in?**

It won't. With server-side fallback and Resumable Messages (beta on the Claude API, header `resumption-2026-10-08`), a resuming request doesn't fall back. When Claude refuses one, start the turn again.

There is one possible alternative. If the turn paused at `pause_turn`, you might be able to retry on another model yourself. Look at `stop_details.resumption` on the refusal: if its type is `available_on_other_model`, resend within 5 minutes with the token in `resumption.token`, a `model` that a fallback credit retry allows, and no `fallbacks`.